Forty training cases still fail for a Claude-powered museum audio-guide writer, and the score has been flat for three rounds. The developer's plan is to glance at the grader's one-line verdicts and guess at a common theme.

The Claude API hill-climbing workflow (`/claude-api hillclimb`) handles a stall more systematically, with a categorization round. A fresh analyzer subagent is spawned, under the same isolation as the analyzer used in ordinary rounds. It takes every remaining failure in the train split (the cases that are read while iterating) and reads each transcript far enough to identify the root cause. Each failure lands in one of five buckets:

- artifact gap
- grader disagreement
- harness / infra
- structural
- variance

For the audio-guide writer, that means all forty transcripts get read, and the verdict lines alone are not enough to assign a bucket.